**Billing model of a workflow run**

Workflow runs, the background executions of programs that an agent writes to coordinate many agents in Claude Managed Agents (beta), carry no separate price. Charges come from tokens: whatever the run's agents consume is billed the same way as the rest of the session's tokens, using the rates of the model that handled each request. Those rates vary between models, including the price of a cache read. The run's model requests also count toward the session's budget.